An employee who wants to see how direct deposits are split can review that information inside Claude, with the account numbers masked. The Claude marketplace listing that describes this says the masking always applies. The feature belongs to the isolved People Cloud connector, which gives employees self-service access to their own isolved HR data, subject to the services that their organization has enabled and to its isolved configuration.